**The pull request description in anthropic-sdk-python**

A pull request description in the anthropic-sdk-python repository has three required parts under the repository's CLAUDE.md. It says what was wrong, with a before-and-after example. It says what changed. It also says how the author knows the change works. A related rule for contributors to the Anthropic SDK for Python, "Keep it current", tells the author to update the description when later commits change the scope of the pull request.